**Roots in the MCP Inspector's Server Settings**

**Roots** is a per-server option in the Server Settings of the MCP Inspector web client. It defines the roots that the Inspector advertises through the `roots` client capability. A connected server can ask for them with a `roots/list` call. One server that does so is `@modelcontextprotocol/server-filesystem`, which calls `roots/list` to learn its allowed directories.